The topic in the Zoom Video SDK is the session ID. It is the first argument to `client.join()`, and any string can serve as one. Participants who join with the same `topic` string end up in the same session. The `build-zoom-video-sdk-app` skill in the partner-built Zoom plugin for Claude illustrates this with two users sharing the topic `my-custom-session-123`, each also passing a signature (a JWT for authorization) and a user name.

```javascript
await client.join('my-custom-session-123', signature, 'User Name');

// Other participants join the SAME session by using the SAME topic
await client.join('my-custom-session-123', signature, 'Another User');
```